If Claude in Chrome keeps asking about websites while a task in Claude Desktop on 3P (third-party mode) runs in "Skip all approvals" mode, two conditions are worth checking. The model has to support Auto mode, and the managed-configuration key `autoModeEnabled` has to be `true`. Only with both met does the asking stop, and then for most websites. The mode itself is allowed by a separate key available since version 20.3155.0, `skipApprovalsEnabled`.